At a mining equipment supplier, the sign-in service answers only on the office network. A developer exposing a service-manual search tool to claude.ai wonders whether the ordinary setup clicks still apply.

For a Claude Enterprise MCP tunnel, two conditions call for special OAuth handling before a connector is added: the OAuth authorization server sits inside your network, or its source-IP allowlist blocks Anthropic. Either one is enough. The procedure then turns on two questions: does the authorization server have a route on the tunnel, and does it use split metadata?

| Route | Split metadata | Procedure |
| --- | --- | --- |
| No | Not asked | Set up OAuth sign-in in place of the standard steps |
| Yes | No | Set the **Tunnel OAuth configuration** in place of them |
| Yes | Yes | Check `authorization_servers`, then use the standard steps |

That field is in the MCP server's `/.well-known/oauth-protected-resource` and must list the route's hostname, or sign-in can fail.